A technical writer named Priya keeps a running project journal and has been copying Claude's condensed recap into it by hand whenever a long Claude Code conversation gets summarized. The PostCompact hook event fits this job. A hook is a handler Claude Code runs automatically at a point in its lifecycle, and PostCompact fires once a compact operation has finished. It exists for reacting to the compacted state, such as logging the generated summary or updating something outside the session, like Priya's journal file.

The event has limits. A PostCompact hook has no decision control, so it can't approve or reject anything, and Claude Code discards the `systemMessage` and `continue` fields if the hook returns them. If Priya ever wanted to stop a compaction from happening, she would need a PreCompact hook, which runs beforehand and can block by exiting with code 2.